**Q: We'd like to label our Zoom Rooms. Before anything gets attached to a room, how do I see the existing labels and make a new one?**

The Zoom Rooms API calls these labels tags, and both tasks use the `/rooms/tags` path:

```http
GET https://api.zoom.us/v2/rooms/tags
POST https://api.zoom.us/v2/rooms/tags
```

With `GET`, the operation `listZoomRoomTags` lists all Zoom Room tags. With `POST`, the operation `createZoomRoomTag` creates a new Zoom Rooms tag. Assigning tags to a room is a separate call, `PATCH /rooms/{roomId}/tags`. The listing and creation calls are two of the 7 Zoom Rooms Tags operations in `rooms.md`, part of the Zoom plugin's rest-api skill in the anthropics/knowledge-work-plugins repository.